No text-block type shows up among the imports of the Rust quickstart for the Claude API, since the program prints the reply in one line, `println!("{}", message.text());`, and never iterates over content blocks. What it does import are the types for building a request to `claude-opus-5-6`, where the builder is given `.model(Model::ClaudeOpus5_6)` and `.max_tokens(1000)`, plus the client. In the Anthropic Rust SDK the request types sit in `anthropic::types::messages`, and `Client` sits at the crate root.

```rust
use anthropic::{
    Client,
    types::messages::{MessageCreateParams, MessageParam, Model},
};
```